# Design note: several support agents, one vault

**Context.** Two agents in Claude Managed Agents work together in a multiagent session on incoming support tickets, and both call the same OAuth-protected MCP server. Neither acts for a particular person, which is the situation that workload authorization grants (WAG) are meant for. WAG is in beta on the Claude API and available by request. An agent that read one employee's email would be different: it would use that user's token, stored in a vault.

**Decision.** Both agents use a single vault, the container of credentials referenced at session creation, with one `wag` credential for the ticket server.

**Why sharing keeps identities apart.** A `wag` credential points at a server and doesn't say who the caller is. Identity comes from the grant. When a session calls the server, Anthropic signs a short-lived JSON Web Token (JWT) that identifies the agent and the organization, exchanges it at the server's authorization server for an access token, and makes the call with that token. Each grant holds its own agent's ID, and each agent ends up with a separate access token. The credential itself is configured only once.

**What the authorization server may ask for.** Besides the issuer URL that identifies the organization, registration can require either or both of these:

- **Agent IDs.** Both agents call the server in the multiagent session, so both belong on the list. An inline agent operates under the identity of the session's agent.
- **A workspace ID.** The right value is the workspace where the sessions run. It extends to every agent in that workspace, including agents created later.